**Skills and subagents in Claude Code**

A skill in Claude Code is a reusable set of instructions, knowledge, or workflows that can be loaded into any context. A subagent is an isolated worker: it has its own context, runs separately from the main conversation, and hands back only a summary. The two solve different problems. Skills suit reference material and workflows that you invoke. Subagents suit tasks that read many files, work that runs in parallel, and specialized workers.